**Q: A colleague mentioned that Anthropic has published something for building diligence checklists on private equity deals. What is it, and where does it live?**

That is the `dd-checklist` skill. It belongs to the private-equity vertical plugin in Anthropic's GitHub repository anthropics/financial-services, at `plugins/vertical-plugins/private-equity/skills/dd-checklist/SKILL.md`. A vertical plugin in that repository bundles skills, slash commands and data connectors for one area of financial services.

The skill generates and tracks due diligence checklists tailored to three things about the deal: the target company's sector, the deal type and the complexity. It covers all major workstreams and provides request lists, status tracking and red flag escalation. The repository's README says its agents draft analyst work product for review by a qualified professional.